**Does the console logging have to go?**

Marisol maintains a Java service that gives an AI assistant access to warehouse stock levels, and clients reach it over HTTP. A code reviewer flagged its console log output, having read that such servers must never print to the console. Marisol is about to spend an afternoon rerouting logs.

She can leave them in place. Her service is an HTTP-based Model Context Protocol (MCP) server, and for that kind of server, logging to standard output (stdout) is fine because it doesn't interfere with HTTP responses.

The reviewer's rule belongs to STDIO-based MCP servers, which talk to the client over standard input and output. In those, `System.out.println()` and `System.out.print()` are forbidden, since writing to stdout corrupts the JSON-RPC messages and breaks the server. If Marisol ever ships a STDIO version of the service, the stdout logging has to be removed from it.